**One Claude reply, two readers**

When Claude uses a tool through the Messages API, including on Google Cloud's Vertex AI, its reply typically serves two audiences. A person can read an explanation of what Claude is doing, and the developer's program gets instructions on which function to run and with which parameters. These two jobs sit in separate entries of the assistant message's `content` list. The human-readable explanation is the text block, and the instructions for the code are the ToolUse block. Together they make up a typical multi-block assistant message.